When members of a Claude Enterprise organization can't use a connector managed in organization settings, one possible cause is that no Owner has accepted its terms, a per-connector requirement of the unified HIPAA configuration. Once an Owner accepts, the connector remains outside the Business Associate Agreement (BAA) with Anthropic, which means it still isn't a place to process protected health information (PHI).